**Directory permission and the organization Owner role in connector publishing**

The **Directory** permission lets a person publish an approved connector (a remote MCP server or MCP App) to Claude's Connectors Directory, and an organization Owner can do the same. This matters when the connector's author opens its page in the developer portal at claude.ai/directory/manage and the **Publish** button isn't shown. In that case the author asks an Owner, or anyone who holds **Directory**, to publish the connector. Listings that use an option under **Users connect to different URLs** also need the **Verified** label before they can be published.